**Remote MCP server plus Console agent builder: how do I hook them up?**

Add the server by its URL. MCP servers are one of the fields in the agent definition that the Claude Console's visual builder walks you through when you configure an agent for Claude Managed Agents (beta). In that field you enter the address of the remote MCP server, and you can also authenticate the agent so that it takes action on your behalf. Both steps happen in the visual interface, so you can set up the connection before you have written any code. MCP tools then belong to the builder's Tools field, where they sit alongside the pre-built agent toolset as a way to extend the agent's capabilities.